Conversations in a language-school scheduling bot pass through a message queue that compacts the request body and sorts its keys alphabetically. The bot runs on Claude Fable 5.2, and its developer has been storing raw request bytes so that nothing ever shifts by a character.

Byte-level storage solves a problem that doesn't exist. Claude Fable 5.2 has preserved thinking, and the Claude API's prefix check confirms that the `system`, `tools`, and messages before each returned thinking block match what was there when Claude wrote it. The API parses the JSON first and compares the result, not the text that arrived. These two count as the same:

```json
{"role": "user", "content": "Move my lesson"}
```

```json
{"content":"Move my lesson","role":"user"}
```

Content still matters. If the queue altered the words of an earlier message, or reordered messages, that would count as a change.